**I've run my shop for years and retag by hand every holiday. Which part of Seasonal Planner for Etsy works out which listings suit Father's Day and changes their tags?**

The `season-tag-plan` skill does that. Within the Seasonal Planner for Etsy plugin, available in the Claude marketplace, this skill both plans seasonal tags for Etsy listings and applies them, and its plan gives the tags before and after. Its scope is one holiday, so Father's Day would be a plan of its own. The skill is used when a seller asks which listings fit a holiday, with Christmas, Valentine's Day, Mother's Day, Father's Day and Easter among those it names. To have tag changes reach listings on a later date, the plugin offers a different skill, `schedule-season-change`.